`@anthropic-ai/bedrock-sdk`, Anthropic's TypeScript SDK for Amazon Bedrock, had two releases on 2024-03-04. Version 0.8.0 added support for image inputs, and version 0.9.0 added the Messages API. The `beta.messages.create()` method appears as an addition twice in the changelog, once under version 0.11.0 (2024-10-22) and again under version 0.21.0 (2025-05-09).